An older signed release of the Claude Enterprise MCP tunnel still passes the cosign signature check. For that reason the chart version and the three `sha256:` digests (chart, gateway image, client image) must be read from the MCP tunnel releases page and never picked from the registry. Should Anthropic's signing identity change, that page is also where the updated `--certificate-identity-regexp` value appears.